**What happens to conversations after removing Claude from Slack**

Disconnecting the Slack integration or uninstalling the Claude app leads to automatic deletion: within 30 days, the conversations are removed from Claude. The messages that sit in Slack are a different matter, because the organization's own Slack retention policies govern them. These two rules describe how conversation data is deleted for Claude Tag, the beta Slack integration on Team and Enterprise plans where teammates tag @Claude to hand it tasks.